A retail chain's analytics developer is charting Claude adoption since last year's rollout. His chart is empty before March, although staff were chatting months earlier, and he suspects a bug in his query.

March is when the organization first enabled the Compliance API. Its Activity Feed, the record of activity across the organization, begins recording at that first enablement, and earlier activity is not backfilled. No filter or paging trick will recover those months, so the chart should start at the enablement date.

One case produces older entries. For an organization enrolled in Access Transparency, Access Transparency events are recorded even while the Compliance API is off. The feed can therefore include some of those events dated before the Compliance API was first enabled, and his code should not reject them as errors.